**Compaction, tool-result clearing and memory: which problem each fits**

Compaction, tool-result clearing and memory all make an agent's context window more efficient, but each targets a different problem. Tool-result clearing, which drops old re-fetchable results, fits bulky document reads. Compaction, which summarizes the window, fits long analytical conversations. Memory, which writes notes to persistent external storage, fits knowledge that must survive between sessions. The Claude Cookbook on context engineering illustrates them with a long-running research agent that reads a corpus of documents, takes notes and builds on its findings across multiple sessions, since that workload hits all three problems.